**My lone frontier agent came in cheaper than my orchestrator-plus-workers setup in Managed Agents. So the team pattern is pointless, right?**

Check first whether both did the same work. An agent that reads one source per fact is cheaper because it delivers a less rigorous product. The Claude Cookbook orchestrator-pattern notebook fixes the verification standard in the solo agent's system prompt before comparing bills. That prompt requires:

- at least two independent fetches for every fact: the authoritative page plus one corroborating source
- a re-fetch whenever two sources disagree
- no fact carried forward on one source or from memory
- both source URLs for each fact in the answer
- an explicit flag on any fact where sources conflicted
- a final self-audit listing each claim and checking that it has two cited sources

Rerun your solo agent under rules like these, then compare costs.